Holding an open election to fill a vacant Lead Maintainer seat was one option weighed for the Model Context Protocol project. The objection was that elections can disrupt a project and move slowly during a critical transition, so the option was turned down in favor of appointment by existing maintainers. That decision appears among the alternatives considered in SEP-2085 (Governance Succession and Amendment Procedures), a Final Process SEP created 2025-12-05, which records the design as it stood when accepted.